Grace, a project manager, has to tell her team how much of a code port remains and how much of an engineer's day the next phase will take. She wants numbers grounded in measurement.

The Claude Code Migration Kit builds such a report into its translation step. Under `prompts/04-translation-kickoff.md`, files are translated in batches, and at each batch gate Claude is told to report two things. One is burndown, the progress through the queue. The other is an estimated duration for the next step, which is the survey build, or Steps 5–6 if Step 4 has dissolved into the translation loop.

The estimate comes in two units, wall-clock minutes and active-attention minutes, and it is to be drawn from the batch timings just measured. Grace gets an updated figure at every batch gate.